# How to work with Claude Tag memory in Slack

Claude Tag, Claude inside your team's Slack channels, keeps memory by place, just as it does access. What it saves builds up for the team and is not tied to any one person.

**1. Know the two kinds of notes.** Every channel, public or private, has its own channel notes, and Claude reads them while it works in that channel. Workspace notes are the second kind. They hold things such as organization-wide conventions, and Claude reads them in every channel of the workspace.

**2. Choose the channel you save from.** Workspace notes can be saved only from a public channel. In a private channel Claude reads the workspace notes but cannot add to them, and whatever it saves there lands in that channel's own notes. A convention meant for all teams therefore has to be saved from a public channel.

**3. Review what is stored.** Ask in the channel:

```
@Claude what do you remember about this channel?
```

**4. Fix what is wrong.** Anyone in the channel can correct an entry or remove it.

**5. Keep memory and session state apart.** The channel's own session, which handles top-level messages outside threads, does not last indefinitely. Claude starts a new one when the channel's configuration has changed since the session began, or when the channel and its threads have seen no activity for about an hour. It also retires a session that is about a day old, waiting until the channel and the threads it's working in are quiet. Those durations are approximate and can change. A replacement leaves channel memory and the channel's history untouched. The one thing you will notice is that Claude stops carrying whatever the earlier session had been working on.